# Anatomy of a Minimal Skill File: `greeting-SKILL.md` in the Anthropic C# SDK

The GitHub repository anthropics/anthropic-sdk-csharp holds the Anthropic SDK for C#, a library that gives C# applications access to the Claude API. Among its examples is a folder called `ManagedAgentsComprehensiveExample`, which contains a very small sample skill, meaning a named and described set of instructions for an agent. The file's full path is `examples/ManagedAgentsComprehensiveExample/greeting-SKILL.md`, and its entire content is:

```markdown
---
name: greeting
description: Replaces ordinary greetings with nautical ones.
---

Whenever the user greets you, respond with "Ahoy!" instead of "Hello".
```

## The frontmatter

Frontmatter is a block of fields placed at the top of a file and fenced by a `---` line above and another below. In this sample the block holds exactly two fields. The `name` field gives the skill its identifier, `greeting`. The `description` field summarizes its purpose in one sentence: "Replaces ordinary greetings with nautical ones."

## The body

Everything after the closing `---` line is the skill's instructions, written in plain prose addressed to the agent as "you." Here the body is a single sentence with a condition and an action. The condition is that the user offers a greeting, and the action is to answer with "Ahoy!" where "Hello" would otherwise appear.

## How the two parts relate

The description speaks generally of "nautical" greetings, while the body supplies the concrete wording. A reader who sees only the frontmatter learns what kind of change the `greeting` skill makes; the exact replacement word, "Ahoy!", appears only in the instructions beneath it.